**My script asks the Zoom API every minute whether a meeting has started. Is there a better pattern?**

Use webhooks, which are event notifications that Zoom delivers to your app in real time. The Zoom plugin's `build-zoom-rest-api-app` skill recommends them over polling, because polling every minute wastes API quota. It shows both patterns:

```javascript
// DON'T: Poll every minute (wastes API quota)
setInterval(() => getMeetings(), 60000);

// DO: Receive webhook events in real-time
app.post('/webhook', (req, res) => {
  if (req.body.event === 'meeting.started') {
    handleMeetingStarted(req.body.payload);
  }
  res.status(200).send();
});
```

The handler checks whether `req.body.event` is `meeting.started`, passes `req.body.payload` to `handleMeetingStarted` if so, and responds with status 200 either way. Setup details are in the separate `zoom-webhooks` skill.